A volunteer who handles donor mail for a senior center has a long list of thank-you letters to send. Her mail-merge template says the same thing to everyone, and adding each gift's details by hand takes days.

The `/donor-and-funder-relations` skill in Claude for Nonprofits, used in Claude Cowork, is suited to thanking donors. She describes the task and shares this year's gift records. Claude writes each letter with three details of that donor's gift: the amount, the date, and the purpose.

When the letters are drafted, Claude lists the ones that need a closer look. She should read those first, and she reviews the drafts before they are sent.